If Claude has remembered something wrong or unwanted in a Slack channel, any person in that channel can fix it conversationally: ask what it remembers, then tell it to update the entry or forget it. Direct access to the stored files is an Owner's job. The ⋯ menu on the page for a workspace or a channel leads to Claude Tag's memory files, which the Owner can read, edit or delete.